**Q: Is it true that the Linear × Claude Managed Agents bridge can have the agent iterate against a rubric just by sending a different event?**

Yes, and the extension is called Outcomes. The CLAUDE.md in `managed-agents/linear` of the anthropics/claude-quickstarts repository describes it as a "rubric-graded iterate loop". To enable it, the bridge sends a `user.define_outcome` event instead of `user.message`. Outcomes is one of the optional extensions that Claude is told to offer after the base bridge works. For the event's fields, the same file points to the `/claude-api` skill, whose Managed Agents reference covers outcomes and whose `shared/managed-agents-*.md` docs give the exact shapes.